The playbook-monitor agent in the Commercial Legal plugin for Claude is data-triggered. It watches the deviation log, the record of departures from the team's playbook, and proposes updates to the playbook. A proposal comes when a clause position has been deviated from enough times to suggest that the playbook is out of step with practice.